The subject pattern and claim conditions of a Claude Platform OAuth (beta) app determine which JWTs can serve as its client assertion. `auth.claude.com` accepts any JWT from the developer's identity provider that matches them. A broad pattern therefore lets more tokens authenticate as the app, and narrowing these settings reduces the set of tokens that can do so.